**When I ask Claude something in chat, is it basically searching a database for the answer?**

No. Everything Claude knows about the world comes from one of two places. Either it was baked into the model during training, which is called parametric memory, or it is part of the current context.

In a chat, that gives an answer three possible origins. Claude can draw on knowledge from training, on whatever you put into the conversation yourself, and on material it looks up on its own. The last two both count as context. If you use Claude as an alternative to search, knowing which of these fed a reply helps you anticipate where it might be wrong.